Renée leads a support team at a furniture retailer and is writing a one-page guide for staff who maintain the store's AI phone agents through Claude. She needs the exact names of the actions available for agents, their reference documents and their tests.

The ThunderPhone connector, which links Claude to a workspace on the ThunderPhone voice AI platform, lists them as tools. For managing agents there are `create_agent`, `get_agent`, `deploy_agent`, `duplicate_agent`, `delete_agent` and `discard_agent_draft`. For knowledge bases, the document collections attached to an agent, there are `create_knowledge_base` and `add_knowledge_document`. For testing there are `create_test_scenario` and `generate_test_scenarios`. Her guide should also note that deleting an agent and discarding a draft each need a second confirmation step before anything changes.